# Worked example: summarizing a Managed Agents session's usage and output location on Amazon Bedrock

A team wants a short report on a session titled "Claim 2291". They call the beta Claude API endpoint Get Session (Amazon Bedrock), `GET /anthropic/v1/sessions/{session_id}`, and save the JSON as `session.json`. The saved body matches the endpoint's example response.

The heading of the report comes from top-level fields:

```bash
jq '{id, title, status, working_directory}' session.json
```

This prints the ID `sesn_011CZkZAtmR3yMPDzynEDxu7`, the title, the status `idle` and the directory `/mnt/workspace`.

Consumption figures come from the `usage` object:

```json
"usage": {
  "active_seconds": 0,
  "cache_creation": {
    "ephemeral_1h_input_tokens": 0,
    "ephemeral_5m_input_tokens": 0
  },
  "cache_read_input_tokens": 0,
  "input_tokens": 0,
  "list_cost": { "amount": "2500", "currency": "USD" },
  "output_tokens": 0,
  "server_tool_use": {
    "web_fetch_requests": 0,
    "web_search_requests": 3
  }
}
```

Three details matter for parsing. The `list_cost.amount` value is a string and not a number. Cache creation is split into two counters under `cache_creation`. Web fetches and web searches are counted separately under `server_tool_use`, here 0 and 3. Duration is found elsewhere: the `stats` object holds `duration_seconds` next to its own `active_seconds`.

Finally, the team looks up the output location:

```bash
jq '.resources[] | select(.is_output) | {type, s3_uri, region, mount_path, mount_as}' session.json
```

The match is an `s3_mount` in `us-east-1`, mounted `read_write` at `/mnt/outputs`, with the URI `s3://acme-agents/outputs/sesn_011CZkZAtmR3yMPDzynEDxu7/`. Its `description` reads "The finished claim report".